A construction-software vendor's sync job crashes with "unknown setting" after its script picks a model for Claude in a Slack channel. The offending name, `is_virtual`, matches nothing the script sent.

In a Claude Tag `ccr_agent_updated` event in the Activity Feed, `updated_fields` can hold `is_virtual` beside the changed settings, and it names no setting. It signals that nobody had stored a setting or attached a Bundle (an attachable configuration) on that channel or workspace before the request to the Claude Tag API, which is in beta for Claude Enterprise organizations only.

The job should skip the name when mapping settings, or label the row as a first stored configuration. Two things don't count as stored settings here: the starting model of a code channel (a channel started from another channel), and a reply mode that a person chose in Slack, even when a read returns it.